**I inherited a repo that calls Claude from Python. A teammate says `requirements.txt` tells me which SDK version we run. Is that enough?**

It tells you what the project declares, which is only half the answer. The declared requirement is the `anthropic` entry in a manifest or lockfile: `pyproject.toml`, `requirements*.txt`, `setup.py`/`setup.cfg`, `Pipfile`, `uv.lock` or `poetry.lock`. To see the version of the `anthropic` Python SDK installed in an environment, run this in that environment:

```bash
python -c "import anthropic; print(anthropic.__version__)"
```

Check both before a 0.x to 1.x upgrade. If the project is already on 1.x, skip the dependency bump and just clean up call sites. You may find no declaration at all, as with a bare scripts directory or when `anthropic` arrives through another dependency.